# Three levels of team access to an EFS bucket on Amazon S3

When a Claude Platform workspace sends Transcripts and Safety Cases to customer-owned storage under Enterprise Frontier Safeguards (EFS, in beta), your staff reach the files through permissions that you add to your own users' IAM policies. The resources created by Anthropic's setup file stay as they are.

Five prefixes are involved. Anthropic writes Transcripts to `transcripts/` and Safety Case files to `review-cases/`, `review-summaries/`, and `review-notices/`. Your team writes to `review-responses/`, where no Anthropic role can write, change, or delete anything. Lifecycle rules from the setup file expire every one of these files after the number of days set for each.

| Level | S3 permissions | KMS permission on the key |
| --- | --- | --- |
| Read files | `s3:GetObject` under the five prefixes, and `s3:ListBucket` on the bucket with an `s3:prefix` condition restricted to them | `kms:Decrypt` |
| Also read earlier versions | Add `s3:GetObjectVersion` and `s3:ListBucketVersions`, with the same limits | Nothing further |
| Also write responses | Add `s3:PutObject` on `review-responses/*` | Add `kms:GenerateDataKey` |

The second and third rows each build on the first. A person who only reads needs the top row, and a person who answers Safety Cases needs the top and bottom rows.

Two warnings apply. S3 access must not extend to any prefix beyond these five. And anyone who writes a response must use the bucket's default encryption, since a response encrypted under another KMS key is unreadable to Anthropic.